Building a usage and cost report that covers a parent organization starts with two checks: does the parent have Centralized Management, and is at least one of its organizations on the Claude Enterprise plan? If both answers are yes, an owner or admin of the parent organization opens **Identity and access** on admin.claude.com, goes to the API keys page, and clicks **Create key**. They name the key and choose the scope that the report needs, `read:analytics`.